**`id`, `tags`, `expected`: the opening table of an eval review file**

`id`, `tags` and `expected`, plus a column for the path of any attached file, make up the table at the top of the default markdown file for reviewing a Claude app's eval inputs. After the table, every case gets a section of its own with the input text in a fenced block:

````markdown
| id | tags | expected | attached file |
|----|------|----------|---------------|
| 1 | billing | escalate | |

## 1
```
I was charged twice this month.
```
````